A value supplied by a user or a server may be ignored by Claude Desktop when the device's MDM (mobile device management) profile holds nothing but app-behavior keys. The app disregards such values where they could undo a key that carries this protection, so any of them that the organization uses belong in MDM. The protection covers, among other keys, the update channel, the restart window after a configuration change and the configuration check interval: `releaseChannel`, `relaunchEnforcementHours` and `configRecheckIntervalMinutes`.